`add` is the verb for session resources in the Managed Agents (beta) SDKs: it attaches a resource to a session. The `sessions.resources` group has no `create` method. In Python and TypeScript its complete method list is `add`, `retrieve`, `update`, `list` and `delete`, and in Go it is `Add`, `Get`, `Update`, `List` and `Delete`.

```
client.beta.sessions.resources.add   # Python, TypeScript
client.Beta.Sessions.Resources.Add   # Go
```